An existing connector in Claude, meaning an MCP server connection added from the Connectors Directory before its provider changed the listing's endpoint URL, continues to function after the change. It stays pointed at the endpoint it was installed with, not the provider's new address. The user's authentication with the service is not affected either, so the sign-in made earlier remains in place.